A partner with ten minutes before a client call opens a long proof table and wants to skip to what matters most.

The `/claim-chart` skill in the Litigation Counsel plugin of Anthropic's claude-for-legal repository calls for five items after its markdown table. First come defenses and thresholds: invalidity, indirect and willfulness flags in patent mode, or affirmative-defense flags and pre-pleading Iqbal/Twombly (plausibility) flags in civil mode. Second is the gap list in civil mode or the needs-evidence list in patent mode, which the skill labels the priority output. Third is a "what cuts which way" summary of the strongest and weakest elements. A conclusion line and a citation-verification note close the output. The partner should go straight to the gap or needs-evidence list, which shows where proof is missing.